**Q: Hi! I've got one service that sends Claude Enterprise invitations and a separate little bot that just reports on whether they've gone through. Do both need the same access?**

No, the bot can run with less. Tracking invitation status in the Admin API is a read: `GET /v1/organizations/invites` lists invites and `GET /v1/organizations/invites/{invite_id}` fetches one. An Enterprise Admin API key with `read:members` covers both.

Your sending service needs `write:members`. It invites a person to the Claude Enterprise (claude.ai) organization with `POST /v1/organizations/invites`, which sends an invitation email. The same scope lets it withdraw an invitation with `DELETE /v1/organizations/invites/{invite_id}`, which applies before the invite is accepted. If the service invites people with the `managed` role, whose permissions come from custom roles attached to their groups, the key needs `write:rbac_groups` as well.